**Q: New to this. What are the actual steps when Claude makes a longer, multi-part video with QuickDesign?**

The QuickDesign CLI skill in anthropics/claude-plugins-community sets out four steps:

1. Claude presents a plan summary and you approve it.
2. Claude renders segment 1 only.
3. It posts segment 1's video URL in the chat and calls `AskUserQuestion`, a tool for structured choices, with three options: "Looks good — render Segs 2..N" (recommended if segment 1 is clean), "Re-render Seg 1" (adjusting prompt, reference or duration), and "Cancel the multi-segment plan".
4. Only if you pick "Looks good" does it render segments 2..N in parallel, using the audio extracted from segment 1.